**One run tomorrow needs different tools from the ones my usual Claude Managed Agents agent has. Must I create a second agent for it?**

A one-off change doesn't require a second agent. Under the `managed-agents-2026-04-01` beta, `tools` belongs to the agent, defined with `model` and `system` on `POST /v1/agents`. A session, started with `POST /v1/sessions`, can override those fields by passing its `agent` field in the `agent_with_overrides` form. The override applies to that session only.

You can't skip the agent altogether, though, because a session needs one that already exists. Create the agent first and then start the session. Sessions without overrides refer to the agent in one of two ways:

```json
"agent": "agent_abc123"
```

```json
"agent": {"type": "agent", "id": "agent_abc123", "version": 1}
```